**`display_name` and metadata: all that a vault file contains**

`display_name`, plus metadata, is the complete content of a vault file for `ant apply`, the command of Anthropic's `ant` CLI (2.18.0 or later) that syncs Managed Agents resources from a repo. A file such as `vaults/team.yaml` describes the vault as a container and nothing more. Applying it creates that container. A credential never belongs in the file.

```
vaults/team.yaml   # display_name (+ metadata) only - the container, never a credential
```